**A timeout ate the code exchange response, yet the Console says the customer is linked. How do I get the connection ID and tokens back?**

The lost response held them, and the exchange returns OAuth tokens only once. Recovery in Linked billing (beta, for Claude Platform OAuth apps) turns on the scopes you asked for. With only `billing:attribution`, send the customer through approval again using that same scope; the new exchange gives you the original connection ID plus a fresh access token. If you also requested `offline_access`, the scope that yields a refresh token, approving the same scopes again returns `invalid_grant`. In that case, unlink the customer and have them link again.